Release notes, product updates, important notices and general community announcements for Discord have a dedicated skill in the Claude marketplace plugin Discord Messages Skills by Automations.app. The skill works from verified availability, from the impact of the news and from instructions for the reader. Automations.app lists it under the name `discord-announcement-writing`.